Each morning a ski resort publishes a conditions report written by Claude. To control the result, the developer makes Claude call the snow-depth tool on every request and types the first words of the report into Claude's reply. After the team asks for more careful reasoning about which lifts to recommend, some requests show no reasoning and others fail.

Both habits conflict with thinking, the step where Claude works through a problem before it answers. A forced tool call obliges Claude to use a tool, and a prefill supplies the start of Claude's response. On the Claude Messages API, a request with either one skips thinking or returns an error.

To get reasoned recommendations, the developer removes the forced call and the prefill from those requests, and describes the wanted lookup and opening line in the prompt.